Last spring a regulatory attorney learned about a proposed rule a week after the window for public input had closed. Nobody on his team had been assigned to decide whether to respond.

The regulatory-legal plugin in Anthropic's claude-for-legal repository addresses both halves of this during `/regulatory-legal:cold-start-interview`. The setup feeds `/regulatory-legal:comments`, a comment-period calendar that logs deadlines and surfaces decisions when a comment window opens. When a proposed rule (NPRM) appears from a regulator on his watchlist, the comment deadline is logged automatically. Claude asks whether he wants these flagged so he can decide whether to file a comment. If he says yes, the comment-tracker is enabled and the default owner for comment decisions is recorded in the config:

```markdown
**Comment tracking:** [Enabled / Disabled]
**Default comment decision owner:** [name]
```